**When a `get` or `list` permission is still out of reach**

Read-only permissions do not always come with the read-only role. In Claude Models on Google Cloud (Anthropic managed), `roles/claude.viewer` bundles the `get` and `list` permissions on workspace resources, yet it cannot read encryption key registrations, Safety Cases data, or usage and cost reports. `roles/claude.user` cannot read them either. The permissions involved are `externalKeys.*`, `complianceReviewCases.*`, `complianceReviewNotices.list`, `complianceReviewItems.get`, `usageAnalytics.list` and `costAnalytics.list`, and the one predefined role that holds them is `roles/claude.admin`.